HIPAA eligibility does not extend to batch processing on Claude Platform. A developer checking which endpoint this exclusion applies to will find `/v1/messages/batches`, the path used to submit many Claude Messages requests together for asynchronous handling. That endpoint belongs to the Message Batches API, whose HIPAA status is "Not eligible".